**Steering an analysis toward a new focus**

Suppose colleagues published a single-cell liver dataset centered on the immune system, and a researcher wants to study the parenchymal cells in it instead. The request should explain what the attached data contains, state that the interest lies in parenchymal cells of adult versus pediatric liver, and list the deliverables: going through the differentially expressed genes, creating a heatmap, and identifying enriched pathways or gene sets per sample. Dataset description, focus and concrete outputs together make an effective genomic analysis prompt for Claude.